A manager at a moving company asks one question about the staff prompt checker: "Is it actually stopping anything right now?" The developer needs a quick way to answer.

For Inference hooks in Claude Enterprise, which send prompts and tool calls to an AI security server for an allow or deny verdict, the answer comes from reading two settings, **Enforce verdicts** and **Mode**:

| Enforce verdicts | Mode | State |
| --- | --- | --- |
| Off | Any | Off: the server is never contacted, and nothing is inspected |
| On | **Shadow mode** | Shadow: the server returns verdicts, but a deny blocks nothing |
| On | **Allow the request** or **Block the request** | Enforcing: a deny blocks the request |

Only the last row lets him say yes. In the middle row the server's logs fill up while every denied request still proceeds.